# Secrets inventory: sorting four Anthropic keys before a Compliance API project

An operations team listed every Anthropic key that it held and marked which ones could call the Compliance API.

| Entry | Prefix | Origin | Compliance API |
| --- | --- | --- | --- |
| Chatbot backend | `sk-ant-api03-...` | `platform.claude.com/keys/api-keys` | No |
| Usage dashboard | Not recorded | claude.ai API settings | No |
| Admin scripts | `sk-ant-admin01-...` | Claude Console Admin keys page | Partly |
| Project export | `sk-ant-api01-...` | claude.ai API settings | Yes |

**Chatbot backend** is a Claude API key, meant for calling Claude models. **Usage dashboard** is an Analytics API key for the Claude Enterprise Analytics API. It comes from the same claude.ai page as the fourth entry, yet the Compliance API does not work with it.

**Admin scripts** is a Console Admin API key, which an organization admin creates. Besides the Admin API, it serves two parts of the Compliance API: the Activity Feed and Safety Cases, the latter requiring that the key be created while the Safety Cases API is available.

**Project export** is a Compliance Access Key, available only to organizations in a Claude Enterprise tenant. It works with all Compliance API endpoints except parts of the Safety Cases API.

**Finding.** The last two keys sat in a checked-in settings file. Both must move to a secrets manager and be handled like production database credentials, which rules out source control and SIEM forwarder configuration. The export key holds `read:compliance_user_data`, so it can read every chat, file, project and session transcript in each organization that it covers, including content the primary owner has never seen. With `delete:compliance_user_data`, a key could also permanently delete chats, files, projects and code artifacts.